If a Claude Platform report meant to show only untagged usage appears to include everything, check whether the tag key exists. In the Usage and Cost Analytics API, an empty filter entry such as `tags[claude_project][owner][]=` matches all usage when the organization never created `owner`. The reverse symptom, no matching usage for `tags[claude_project][owner][]=platform`, can have the same cause, because a value on an uncreated project tag key matches nothing. Project tag filters are in beta under `analytics-usage-cost-2026-08-24`.